Web fetch, the Claude API tool declared with `"name": "web_fetch"`, is called when a request points at one specific page or document. The clearest trigger is a URL that is already present, whether a user typed it into the conversation or an earlier tool result returned it. With the tool enabled on a supported model such as `claude-opus-5-6`, the prompt "Summarize this article: `<url>`" leads to a fetch. Because it is a server tool, the API retrieves the content during the request, and Claude answers from that content. URLs that appear only in Claude's own output cannot be fetched.